# Worked example: sorting one member's workday by BAA status

A Claude Enterprise organization has accepted Anthropic's Business Associate Agreement (BAA), and its Primary Owner has also applied the HIPAA configuration, the separate setup for Claude Code (local mode) and Cowork (local mode). An administrator goes through what one member wants to use in a day.

The member begins in a project in chat. That is eligible, because BAA eligibility for Projects applies to chat. A project in any other product would not be covered, even if the organization leaves it accessible.

Claude then produces an artifact in the same chat, which is eligible too. A published artifact page is a different case and is not covered.

Next comes a task in Cowork in Claude Desktop. It is eligible because the HIPAA configuration is applied, and it would not be otherwise. The administrator adds a caveat here: artifacts in Cowork (local mode), like those in Code (local mode), are not covered even where members can reach them.

The member asks about running the same task with Cowork in the cloud. The answer is that the BAA does not cover it.

Last, the member wants to turn the results into a deck with Claude Slides (beta) or a document with Claude Docs (beta). Neither is covered, and Claude Design (beta) has the same status.